Reusing a team's actual components, the Figma connector listing in the Claude marketplace claims, raises the quality of generated output. For that reuse to happen, AI agents need to be told which components already exist. The Figma MCP server supplies that knowledge, drawing it from Code Connect information and passing it on to the agents.